A solutions architect at an insurer sketches a tree on the whiteboard: a lead agent hands tasks to three helpers, and one helper hands pieces of its task to helpers of its own. Before building, she checks whether that bottom layer is allowed.

It is not. The README for the managed-agent templates in Anthropic's anthropics/financial-services repository describes `callable_agents`, the multi-agent delegation feature in Claude Managed Agents, as a research preview that supports one delegation level. An orchestrator, the lead agent, can call workers, but workers cannot call further subagents.

The repository's own templates fit within that limit. `gl-reconciler`, for instance, has three leaf workers named reader, critic and resolver. In a template's `agent.yaml`, an orchestrator lists a worker like this:

```yaml
callable_agents: [{manifest: ./subagents/x.yaml}]
```

She redraws her design so that every helper sits directly under the orchestrator.